**`ResourceInitializationError` on Claude apps gateway ECS tasks, and the variables to set**

ECS tasks for Claude apps gateway on AWS fail with `ResourceInitializationError` when the OIDC client secret has no version, because they inject `latest` of it as they start. In the Terraform module from anthropics/claude-code, both the secret and its version come from the required variable `oidc_client_secret`. Other values are set alongside it: `image_tag`, `corporate_cidr`, `private_subnet_ids`, `vpc_id`, `region`, and `acm_certificate_arn` for the certificate that the ALB's HTTPS listener serves on the `public_url` host. All seven go in `terraform.tfvars`.